**Q: When the policy monitor reports a gap, do I get draft wording or only a description?**

Draft wording is included. In the sweep report template of the `policy-monitor` skill (ai-governance-legal plugin, anthropics/claude-for-legal), each REQUIRED gap, where the AI policy misrepresents current practice, has these fields:

- **Source:** the filename or output type that triggered it
- **What's happening:** a plain description of the new practice
- **Current policy:** a quote, or "No coverage"
- **Gap:** what is missing or inconsistent
- **Suggested language:** text that is specific and consistent with the house style of the actual policy

ADVISABLE gaps, where the policy is silent but not in conflict, list the filename, a description, the current policy quote or "Silent", and suggested language.